**Q: I'm writing an MCP client and want to reject odd-looking tool names. Can I apply my own stricter naming rules?**

Validation is allowed, but it should follow the protocol's format. The Model Context Protocol (MCP) specifies a format for tool names, and a client can check the names that a server lists against it. The constraint on you is that a tool name conforming to the specified format should not fail validation by an MCP client. A stricter rule of your own that turns away conforming names would go against that guidance. Base the check on the format that MCP specifies, and accept every name that matches it.